A reviewing lawyer can check a draft brief only if each statement in it leads back to something. For factual statements, that means a pointer into the record: an exhibit, a Bates number, or a deposition page and line. For statements of law, it means a case citation with a pincite to the exact supporting passage. Anthropic builds both requirements into brief-section-drafter, a skill in the litigation-legal plugin of its claude-for-legal repository, which instructs Claude to cite everything when it drafts a brief section.